A per-message effort change on Claude Sonnet 5.5 sets a new effort level mid-conversation and holds for every later turn until another change replaces it. The feature is in beta and requires adaptive thinking. In an interactive session running at `low`, a developer can add a change to `high` before the user's hard problem, then add a change back to `low` after Claude answers it.